Before planning a Terraform configuration that contains Managed Agents resources on the Claude API, confirm two things: which workspace your credential acts in, and that this workspace has been created. The destination of those resources follows from the credential behind the Anthropic provider's default block, the unaliased block used by every resource that has no `provider` line. Its workspace must be in place ahead of the plan.